An agent migrating a codebase through the Claude API might lose track of a file path after its history is summarized, because the default summary didn't carry it. When a later turn needs something the default drops, the developer can change the instructions that shape the summary. In compaction on demand (beta), that is done with a custom summarization prompt, which takes the default prompt's place.